**Q: Empty `chatbot.py` open, following Anthropic's customer support agent guide for Claude. What are the imports, and what does the constructor need?**

A: There are three imports: your own constants and quote function from `config`, the client class from the Anthropic Python SDK, and `load_dotenv`.

```python
from config import IDENTITY, TOOLS, MODEL, get_quote
from anthropic import Anthropic
from dotenv import load_dotenv

load_dotenv()


class ChatBot:
    def __init__(self, session_state):
        self.anthropic = Anthropic()
        self.session_state = session_state
```

The constructor takes one argument, `session_state`, the object whose `messages` list holds the conversation history. In the guide's Streamlit app it is supplied as `ChatBot(st.session_state)`. `Anthropic()` is created with no arguments, and the guide's prerequisites have you set your Claude API key in the `ANTHROPIC_API_KEY` environment variable.